**Where in Claude Desktop do I switch on SSO for our LLM gateway? And should the URL end in `/v1`?**

Leave `/v1` off. Claude Desktop appends `/v1/messages` itself, so the **Gateway base URL** is just your gateway's address, for example:

```text
https://llm-gateway.example.corp
```

To get to the setting, open **Developer > Configure Third-Party Inference…**, which is the in-app configuration window. In the **Connection** section, set **Inference provider** to **Gateway** and **Credential kind** to **Interactive sign-in**. Enter the base URL, and then complete the **Gateway SSO IdP (OIDC)** fields, such as Client ID and Issuer URL, with the values from the application you registered in your identity provider.